**Status `403` and the steps to clear it**

`403` is the error that the self-hosted Claude Managed Agents egress gateway, the proxy between sandboxes and the internet, returns for a request to a host missing from the allowed list. To permit the host, add it to the server's `egress.allowed_hostnames` list as an exact public hostname with no wildcard, then apply the change. Docker Compose deployments run:

```bash
docker compose up -d
```

Kubernetes deployments follow the procedure for applying a change to the settings file.